**One of our regions shows an old bucket as retired in the Claude data controls for our Google Cloud project. Can I delete it and revoke Anthropic's permissions today?**

Not before its `expires_at`. In the Claude API's beta Data Controls API for Google-managed projects, a `BetaGoogleManagedProjectRetiredBucket` object represents a bucket that a region has retired. Until the `expires_at` on that object, you are to keep the bucket, and Anthropic's access to it, as they were when the bucket passed verification. That instruction covers both parts of your question: the bucket itself stays in place, and the access Anthropic had at verification stays unchanged for that period.